4,096 characters became the default cap in Claude Code on October 9, 2026, for an MCP server's instructions and for the tool descriptions sent up front. That figure doubled the earlier 2,048, and the release that raised it was Claude Code 2.1.296. Anthropic's own first-party MCP servers at `api.anthropic.com` stopped being cut at that length five days later, in version 2.1.299.